**All our outbound traffic goes through a proxy that does TLS inspection. Can Claude Desktop work with Claude for Government behind it, and what should I test?**

Claude Desktop supports routing its traffic through your network's proxy server. Because your proxy inspects TLS, validate three things on a pilot device before rollout: signing in, sending a message, and a shell command that Claude runs. Test all three instead of stopping at a successful login. Keep in mind that sign-in takes place in the user's default browser, not in the app, so the browser on the pilot device must reach the Claude for Government host, the Claude for Government sign-in service and your agency's identity provider.